Dainius Kavoliunas, Head of Product for Hostinger Horizons, described an operational benefit of Claude in Anthropic's case study: "Operationally, integrating Claude has significantly accelerated our feature development cycle for Horizons." His explanation was that the model understands complex, multi-step instructions, so the team behind Hostinger's AI website builder can prototype and deploy new application templates in response to user demand. He called this a major competitive advantage for Hostinger.